**Annotated listing: fetching an Idira SWA JWT-SVID in Python for the Claude API**

The program below authenticates through Workload Identity Federation with a token provider, a function that obtains a JWT-SVID (the short-lived JWT carrying a SPIFFE ID) from the Idira Secure Workload Access (SWA) Agent.

```python
import os
import anthropic
from anthropic import WorkloadIdentityCredentials
from spiffe import JwtSource  # (1)

AUDIENCE = "https://api.anthropic.com"
jwt_source = JwtSource()  # (2)


def fetch_jwt_svid() -> str:
    svid = jwt_source.fetch_svid(audience={AUDIENCE})  # (3)
    return svid.token  # (4)


client = anthropic.Anthropic(
    credentials=WorkloadIdentityCredentials(
        identity_token_provider=fetch_jwt_svid,  # (5)
        federation_rule_id=os.environ["ANTHROPIC_FEDERATION_RULE_ID"],  # (6)
        organization_id=os.environ["ANTHROPIC_ORGANIZATION_ID"],
        service_account_id=os.environ["ANTHROPIC_SERVICE_ACCOUNT_ID"],
        workspace_id=os.environ.get("ANTHROPIC_WORKSPACE_ID"),  # (7)
    ),
)
```

1. `JwtSource` belongs to a third-party SPIFFE library, installed with `pip install spiffe`. `WorkloadIdentityCredentials` comes from the Anthropic Python SDK.
2. The `JwtSource` object connects to the SWA Agent socket named by `SPIFFE_ENDPOINT_SOCKET`.
3. The braces make a set, because `audience` takes a set of strings. It should have one member, `https://api.anthropic.com`. A JWT-SVID that also names another service's audience could be presented to Anthropic by that service.
4. The provider hands back the token string and not the `svid` object.
5. The function is passed by name, without parentheses. The SDK invokes it on every occasion that it needs a new access token.
6. The rule, organization, and service account IDs are read with `os.environ[...]`.
7. The workspace ID is the one value read with `os.environ.get`.

Once built, `client` makes ordinary calls such as `client.messages.create(...)`, and a reply from Claude, when the program is run where the workload runs, shows that the setup works.